**Finding the deck or spreadsheet you asked Claude for**

After a request like "Turn this analysis into a 10-slide deck," look next to the conversation for the result. That is where created files are shown once Claude Cowork and chat have been merged on an account. From there the work can continue by asking Claude to keep refining the file, or the file can be downloaded for use elsewhere. Pro, Max, and Ultra accounts receive this merged Claude experience in stages, while Team and Enterprise plans need Chat and Cowork unified turned on.